A marketing team launching a cybersecurity product such as AcmeSecurity Pro wants a press release that says only what its product briefs and market reports support. The prompt can limit Claude to those documents, request the draft, and then require a direct supporting quote for every claim. Anything without a quote is removed, with empty [] brackets left at the spot. This draft-then-verify prompt is one way of verifying with citations, a basic strategy for reducing hallucinations, or factually wrong and context-inconsistent statements. Validate critical details before relying on the result.